MCP tunnels, a feature for connecting Claude to MCP servers inside a private network, became available as a research preview on May 19, 2026. Anthropic announced the release in the Claude changelog, where the entry carried a Beta label and listed the account type as API. The preview was not switched on for everyone at launch: anyone who wants to use MCP tunnels has to request access first.